The operations page for an esports league shows a single red label, "bad credential", whenever its Claude export can't sign in. Staff want to know what to do next without paging the developer.

The Compliance API already supplies the detail. A 401 with `error.type` `authentication_error` for a key carries one of three messages:

- `API key is invalid.` The value matches no usable key. Compare it with the stored secret, and create a new key if that copy is wrong.
- `API key has been deactivated.` The key was disabled or deleted. Re-enable a disabled key; replace a deleted one.
- `API key has expired.` A Console Admin API key (`sk-ant-admin01-...`) passed its expiration date. Create a new key.

Detect the failure by status and type, then display the message to staff. The wording is stable enough for a runbook but might change over time.